**Q: If the same tool gets called twice, I end up with two separate copies of my MCP app widget in the conversation. Is that expected?**

Yes. The `build-mcp-app` skill in the `mcp-server-dev` plugin (anthropics/claude-plugins-official) describes exactly this behavior for MCP app widgets, the interactive HTML that a host renders inline in chat. The widget's iframe persists in the transcript, and the next call to the same tool mounts another iframe alongside it. There is no explicit "submit and close" step that dismisses a widget. Each instance is long-lived, but instances are not reused across calls, so a second call gets its own fresh iframe while the first one stays mounted.